**Q: We're a small team hoping to move from several agents to one loop. A colleague says about ten test cases is enough to begin. Can that really be true?**

Your colleague matches Anthropic's advice. In its October 2026 article on folding subagents into the main agent loop, Anthropic says the first migration step is creating an eval set, a collection of test tasks that helps you decide whether a given subagent should be folded in, and that even 10 golden examples are enough to start. The structure Anthropic has seen work has two layers: one shared end-to-end set owned by a central team, and smaller eval sets shipped with each skill by the team that owns that skill.